**Q: I get stuck while building with Claude and want to talk to other developers while I'm still working on the problem. I've heard the Claude Discord is meant for that kind of live help. True?**

True. The Claude Discord is one of the online spaces that Anthropic points builders to for connecting with each other to learn and share. Anthropic describes it as offering real-time help, project sharing, and active discussions with thousands of developers. So beyond asking for help, you can post what you have built and join ongoing conversations. The Discord is part of the wider Claude Community, which also includes Claude Community Events hosted globally by Claude Community Ambassadors.